# How to add a service account to a workspace with curl (Claude API, beta)

These steps use Add Workspace To Service Account, a beta organization method of the Claude API, to make a service account an admin of a workspace.

**1. Get the right credential.** The endpoint needs an OAuth access token that carries the `org:admin` scope. You can obtain one by running `ant auth login --scope org:admin`, or through a workload identity federation rule. An Admin API key is not accepted here.

**2. Prepare the body.** It has two parameters. `workspace_id` is the tagged ID of the workspace that the service account should join. `workspace_role` is the role the service account will have in that workspace.

**3. Decide on headers.** Two headers are optional for this method: `anthropic-version`, which is a string, and `anthropic-beta`, which is an array of AnthropicBeta values. The call below sends only the first of them, alongside the content type and the bearer token.

**4. Send the request.** Put the service account's ID in `SERVICE_ACCOUNT_ID` and replace the placeholder `"workspace_id"` value with the real tagged workspace ID.

```bash
curl https://api.anthropic.com/v1/organizations/service_accounts/$SERVICE_ACCOUNT_ID/workspaces \
    -H 'Content-Type: application/json' \
    -H 'anthropic-version: 2026-10-21' \
    -H "Authorization: Bearer $ANTHROPIC_API_KEY" \
    -d '{
          "workspace_id": "workspace_id",
          "workspace_role": "workspace_admin"
        }'
```

Despite its name, the variable `ANTHROPIC_API_KEY` must hold the `org:admin` OAuth access token from step 1, because that is the only kind of credential this endpoint takes.